**Workspace ARN or `"*"` for telemetry destination actions?**

Use `"*"` for seven of the nine. On Claude Platform on AWS, the IAM actions for telemetry destinations are account-scoped, with two exceptions. Account-scoped means that the action isn't tied to a workspace, so an ARN of the form `arn:aws:aws-external-anthropic:{region}:{account-id}:workspace/{workspace-id}` has no effect on it.

The seven that need `Resource: "*"` are `CreateAccountTelemetryDestination`, `GetAccountTelemetryDestination`, `ListAccountTelemetryDestinations`, `UpdateAccountTelemetryDestination`, `DeleteAccountTelemetryDestination`, `TestAccountTelemetryDestination` and `ListAccountTelemetryDestinationWorkspaces`. Even the last one, which lists a destination's workspaces, is account-scoped.

The exceptions are `AddTelemetryDestinationWorkspace` and `RemoveTelemetryDestinationWorkspace`. Those two apply to the workspace named in the route, and only on a destination whose **Workspaces** option is **Selected**.